Which app holds the file determines where to look for Claude's help. For Google Docs, Google Sheets, or Google Slides, the guidance to follow is the separate support article "Use Claude in Google Docs, Sheets, and Slides." For Microsoft's Excel, PowerPoint, Word, or Outlook, the matching product is the set of add-ins that work inside Microsoft 365 apps, named Claude for M365.